**With SCIM running everything, is the Admin API useless to us?**

*Our Claude Enterprise membership is driven by the identity provider, so I've been telling people the API is effectively disabled.*

It remains useful. Reads work under every single sign-on mode, so you can still list members, look someone up by email, and read groups and custom roles. Signing a member out everywhere, which is in beta, also works whatever mode your organization uses:

```
POST /v1/organizations/users/{user_id}/sign_out
```

What single sign-on blocks is narrower than you've been describing. Invite creation, role updates, and member removals each return 400 when the identity provider controls that particular area. With SCIM provisioning, for instance, removing a member through the Admin API fails, while ending their sessions is still available.